**Can the async wait tool be declared under some other name, like `await_jobs`? `wait` is already taken by one of our own tools.**

No. In the Claude Messages API, the wait tool that async tools use is always named `wait`, so the rename has to happen on your side. If `tools` lists both the wait tool and a custom tool named `wait`, the two entries share a name, and the API rejects the request with the 400 error `Tool names must be unique` before it calls Claude.

Pick a different name for your custom tool, for example `pause_queue`, and leave `wait` to the wait tool. If the conversation already has calls to your custom tool, rename those calls in `messages` too.